Raising the goal is an option the math-proof plugin's siege skill gives its judge sub-agent once the current goal is PROVED and a more significant result, either a stronger statement or the general case, looks within reach of the remaining rounds. The raise is always entered in the claims ledger as an OPEN [GOAL] line with the locator `roundN_plan`, N being the current round's number. It is never written as a PROVED line claiming more than the result files prove. If the problem posed the claim and it is proved as posed, there is nothing to raise to and the judge concludes.